**What `project_tag_keys.values.create` needs**

`project_tag_keys.values.create` takes a tag key's `tkey_` ID and a `value`, and puts that value on the tag key's list. This Python SDK method is in the beta Admin API for Claude Enterprise project tags. You need it when the tag key accepts only listed values and yours is absent. Tag key names and values are visible to everyone in the organization, so leave sensitive information out of them.

```python
client = anthropic.Anthropic()

tag_value = client.beta.organization.apps.project_tag_keys.values.create(
    "tkey_011CApj74oBi3YEPAowfXi4W",
    value="CC-4410",
)
```